At startup, a weather-modeling service sends a throwaway request to whichever Claude model is configured, just to see whether it fails. The developer wants to know if the model can keep chatting while a slow forecast run is pending, and her hard-coded list goes stale whenever a model is released.

The capability she is probing is async tools on the Messages API, where a slow call is first answered with a `tool_result` that has `status: "running"` and gets its final result later. On the Claude API, no trial request is needed. Her code can read the model's value from the Models API before sending anything:

```
capabilities.async_tools.supported
```

Claude Opus 4.8 and newer models, such as `claude-opus-5-6` and `claude-haiku-5-5`, support the feature, and this value is the way to check a model newer than the published list. Older models return a 400 error for such requests.